**Q: How do I raise the usage-credits spend limit that Claude Code says I've hit?**

The steps depend on your plan.

**Pro, Max, and Ultra:** increase your monthly spend limit in **Settings > Usage** on claude.ai (https://claude.ai/settings/usage), or run this in Claude Code:

```text
/usage-credits
```

**Team and Enterprise:** if you manage billing, increase the limit in **Organization settings > Usage** (https://claude.ai/admin-settings/usage). Otherwise, ask an admin to do it. On these plans, `/usage-credits` sends that request to your admin for you.

A Slack channel's monthly spend limit follows a different route: an org owner or the channel's manager raises it on claude.ai. If your message names a reset time for your plan's usage window, you can wait for that reset instead.